**Q: "Naive" timestamp. Meaning? And how do I tell if I have one?**

In the Claude for Manufacturing plugin's onboarding time interview, "naive" describes a bare local time, one with no timezone attached. Such a timestamp cannot be safely compared to anything until its zone is declared. To check, open one file from the system and look at whether the timestamp ends in an offset or a zone suffix. If it has neither, it is naive.

Being naive is not itself the problem. The plugin's `time-config.md` reference treats a naive data source with a declared zone as workable. A naive data source whose zone has never been declared is a blocking gap.